# Claude Opus 5.6 and Sonnet 5.6 in Claude Code

Claude Code 2.1.354, released on December 21, 2026, introduced two models. Claude Opus 5.6 (`claude-opus-5-6`) came with a 1M context at $4/$20 per Mtok (million tokens). Claude Sonnet 5.6 (`claude-sonnet-5-6`) had the same 1M context at $2/$10 per Mtok. Each became the default of its family on most plans and providers, although Amazon Bedrock's Mantle endpoint (`bedrock-mantle`) did not offer either one yet.

How a user had chosen a model decided what happened next. An Opus 5.5 or Sonnet 5.5 pick saved to the account moved up to 5.6, while a model ID written in settings was left alone. Running `/model claude-opus-5-5` returned a user to the earlier Opus. Tuning did not travel with the pick: effort began at medium on both 5.6 models, and an effort level or auto-compact window saved for a 5.5 model had to be set again through `/effort` or `/autocompact`.

Enterprise plans followed a slower path. Both models started out off, and an admin could turn them on. Once that happened, `opus`, `sonnet` and saved 5.5 picks used the new versions. The Enterprise default itself was to remain Opus 5.5 until January 5, 2027.

The default Opus also changed in one respect beyond its version. It became a model that requires data retention, unless the organization is confirmed for zero data retention with it. Setting `ANTHROPIC_DEFAULT_OPUS_MODEL` was the stated way to remain on Opus 5.5.

For developers moving their own API code, the release updated the `/claude-api` skill with migration and prompting guidance for Opus 5.6 and Sonnet 5.6. The skill also began offering a one-line install of the `ant` CLI on Linux, WSL and macOS.